Online applications, status portals and public dashboards wait in the backlog at state and local agencies, Anthropic says, because the legacy estate takes up every hour that the responsible teams have. Those older systems carry a problem of their own: when a rule change is mandated, nobody is certain what else in the system it will touch, so each change is a risk. Anthropic sets out this pair of problems on the page for its on-demand webinar "Claude Code for State and Local Governments."